Priya leads a four-person backend team at a logistics startup. Her developers currently use one tool to sketch out a feature, another to generate code, and a third to look over each other's work. She wants to know whether a single assistant built on Claude could cover the whole cycle.

One candidate is Kilo by Anaconda, which appears on the Claude marketplace at claude.com under the label "Agentic Engineering Platform" and is marked as powered by Claude. It is an AI coding agent, and developers and engineering teams use it to plan, write, debug and review code. Those four activities match the stages that Priya's team now splits across separate tools, from planning a feature through to reviewing it.